**Procurement says Anthropic-run usage won't draw down our Google commitment. True?**

*Their reasoning: Anthropic operates Claude Models on Google Cloud (Anthropic managed), so it must be outside our deal with Google.*

Their conclusion doesn't hold. Anthropic does run the service, but Claude Models on Google Cloud (Anthropic managed) is billed through Google Cloud Marketplace, and the charges show up on your Google Cloud bill. If your company has a Google Cloud spend commitment, this usage counts toward it in the same manner as your other Marketplace purchases. However your commitment treats Marketplace purchases in general is how it treats this one, so procurement can apply the terms it already uses for those.